**Knowing the requester before any machine starts**

Iker manages infrastructure for a game studio. Graphics programmers need a heavier machine image than web developers, and he has to choose before anything boots. At that point there is no running session to ask.

Claude Code self-hosted environments (public beta on Team and Enterprise plans) cover this with the `spawn-runner` hook. The hook runs on the orchestrator before any runner exists for a queued session. It receives the creator identity in plain environment variables such as `CLAUDE_RUNNER_ACCOUNT_EMAIL` and `CLAUDE_RUNNER_ACCOUNT_ID`, and no session token is verified along the way.

Iker's hook maps account IDs to images:

```bash
case "$CLAUDE_RUNNER_ACCOUNT_ID" in
  user_example1|user_example2) image="graphics-build" ;;
  *) image="standard-build" ;;
esac
```

The IDs and image names are his own placeholders. These variables suit orchestrator-side choices like this one. A downstream service that needs cryptographic proof should verify `CLAUDE_CODE_SESSION_ACCESS_TOKEN` instead.